**Q: Our logs show a handful of Claude Sonnet 5.5 structured-output calls at `medium` effort eating the entire token limit. Bug on our side?**

Not necessarily. With structured outputs at `low` and `medium` effort, Claude Sonnet 5.5 occasionally keeps thinking until it reaches `max_tokens`. At `high` effort and above, that almost never happens.

The `max_tokens` value has to satisfy two limits. It needs room for the thinking plus the JSON, since thinking counts toward it even when the thinking content isn't returned to you. It should also be no higher than you're willing to spend on a single attempt, because a call like the ones in your logs uses all of it. Treat responses with `stop_reason` `"max_tokens"` as failed and retry them.